A user who already has a plant setup written down can hand it over instead of answering every question again. Claude validates it using a render command that rejects rate values and email addresses:

```
plant_setup.py render --profile <file> --out <a new folder>
```

The profile is displayed along with whatever is missing, questions are limited to those omissions, and saving waits for approval in a subsequent turn. This handling of a dropped `## Plant context` file is defined in Claude for Manufacturing's `onboarding` skill.